Paying a cache read price where a cache write price would otherwise apply is the saving available when a refused Claude request is retried on a second model. It covers the tokens the refused request had read from its own cache, and the read price used is the second model's, which differs by model. Nothing else on the bill changes from usual model prices. The Claude Platform beta feature behind this is fallback credit, and using it is free.